The controller of a family-owned manufacturer is told that the business will be valued from its future cash flows, and she wants to know what to collect first.

For a discounted cash flow (DCF) analysis, the `creating-financial-models` skill in Anthropic's claude-cookbooks repository lists seven required inputs:

- Historical financial statements covering 3-5 years
- Revenue growth assumptions
- Operating margin projections
- Capital expenditure forecasts
- Working capital requirements
- A terminal growth rate or an exit multiple
- Discount rate components: the risk-free rate, beta and the market premium

Only the first item is a record of the past. The growth, margin and capital expenditure items look ahead, so she needs assumptions and forecasts as well as her books. For the terminal input the list asks for one or the other: a growth rate or an exit multiple. The skill is a custom package of instructions and code for Claude.